An accountant at a small firm on a Claude Team plan published a plugin to her organization, and no one had to approve it. Her brother, at a large insurer on Claude Enterprise, did the same thing, and his plugin sat waiting for a reviewer. As far as either knows, nobody at their workplaces ever configured this.

Plan defaults explain the difference. The **Publishing** setting, under **Policy** in **Organization settings**, decides whether members can publish skills and plugins and whether requests wait for review. When nobody in the organization has chosen a value, Team plans use **Open**, which means publishing without review. Enterprise plans use **Requires review**, although some Enterprise organizations default to **Open**.

An Owner or Primary Owner who wants different behavior can choose a value explicitly: **Requires review**, **Open**, or **Off**.